# Design note: choices in the Claude orchestration-mode example

An orchestration mode gives a Claude model standing consent to split substantive tasks among parallel subagents through a custom `Workflow` tool. Anthropic's Python example builds it on the Claude API with `claude-opus-5-6`. Four of its design choices are explained here.

**Notices follow the user message.** The mode is announced through mid-conversation system messages, available on the models and platforms that support them. On each turn the agent adds the user's message to `messages` and only afterward adds any due `{"role": "system", "content": ...}` entries. Such a message must follow a user turn, and this position also keeps all cached content before it intact.

**Backlog size and parallelism have separate limits.** `MAX_TOTAL_SUBTASKS` bounds what one Workflow call may queue, and `MAX_CONCURRENT` bounds how many subagents run simultaneously (the PHP port is sequential and ignores it). The model can thus plan a large backlog without launching all of it at once. Subtasks past the total cap are not dropped silently: a note at the top of the result gives their count and asks for a follow-up Workflow call.

**Verification reuses the execution path.** `run_workflow`, the tool's handler, opens one `concurrent.futures.ThreadPoolExecutor(max_workers=MAX_CONCURRENT)`. It calls `pool.map(run_one, subtasks)` for results and then `pool.map(run_one, verify_prompts)` for verdicts. `run_one` launches a subagent through a journal that stores results by prompt hash, so recorded work from either wave is reused on a rerun.

**Verifiers are asked to disprove.** The prompt begins "Adversarially verify the subagent result below: try to REFUTE it." It directs the subagent to rebuild the claims with bash, to look for contradicting evidence, and to treat uncertainty as refutation. The verdict arrives through the `report_findings` tool as 'refuted: <why>' or 'confirmed: <why>', backed by the deciding file:line or command output.